**Can I get token counts and cost for one thread on Bedrock?**

*I want tokens, caching, web searches and cost per thread for Managed Agents on Bedrock. Is that in the thread response?*

The thread's `usage` object covers all of those. The example response of the Get Session Thread (Amazon Bedrock) endpoint, in the Claude API's beta Managed Agents interface, shows this shape:

```json
"usage": {
  "active_seconds": 0,
  "cache_creation": {
    "ephemeral_1h_input_tokens": 0,
    "ephemeral_5m_input_tokens": 0
  },
  "cache_read_input_tokens": 0,
  "input_tokens": 0,
  "list_cost": {
    "amount": "2500",
    "currency": "USD"
  },
  "output_tokens": 0,
  "server_tool_use": {
    "web_fetch_requests": 0,
    "web_search_requests": 3
  }
}
```

Token counts sit in `input_tokens`, `output_tokens`, `cache_read_input_tokens` and the two `cache_creation` fields. `server_tool_use` counts web fetch and web search requests. Watch `list_cost.amount`, which is a string rather than a number and comes with a `currency` such as `"USD"`.